**A secret that stays in the recorded body**

The tools supplied by an MCP connector count toward the comparison that Claude models with preserved thinking, such as Claude Mythos 5.1, apply to replayed `thinking` blocks. Replaying a captured conversation with the preserved-thinking probe therefore resends the MCP server's credential as the harness sent it. Unlike `x-api-key` and `Authorization`, which are headers left out of captures, this value sits in the body. Plan for that by capturing with a test-scoped value and rotating it when finished. The field is `authorization_token`.